Hard trivia for a pub-league app has to be exactly right, so its developer hesitates before nudging the answering agent to hurry. The closest Anthropic measurement is Humanity's Last Exam (HLE), a benchmark of expert-written questions graded against exact reference answers.

There, a single Claude Opus 5.5 agent on the Claude API received two changes: a sentence at the end of the task saying that time matters, and an elapsed-time clock like `[elapsed 252s]` before every request. On the typical question, time fell 14% and cost fell 9%.

The effect on accuracy depended on the grader. With Claude Opus 5 judging, there was no clear change: 0.9 points lower, with a 95% interval from 2.5 lower to 0.7 higher. With Claude Opus 4.6 as a second grader, the score was 1.9 points lower (95% interval 0.2 to 3.7 lower). A small accuracy loss is therefore possible.